**A Claude Code impact report to paste, attach, export or print**

For pasting a summary of Claude Code work into a doc or a review, there is a markdown report. For opening or attaching, there is a self-contained HTML receipt, which prints to a clean PDF and carries an **Export CSV** button. Both files land in the user's home directory, and nothing is published anywhere. These two files are what the Receipts plugin for Claude Code produces.